**Worried about this: if my tool runner compacts, will my `stop_sequences` and JSON output format be gone for the rest of the run?**

They come back. The Claude API rejects three output controls on an on-demand compaction request (beta `compact-2026-09-04`), because they would do nothing on a summarization call: `stop_sequences`, `output_config.format`, and a `tool_choice` whose type is `any` or `tool`. The SDK tool runner omits them from that one request and includes them again on the requests that follow, so there's no need to remove them from your configuration.

Should the runner's compaction request fail with a 400 caused by one of these three, the fix is to upgrade to the latest version of your SDK.